**Who wrote the text that a tool returns?**

A tool that fetches a web page returns whatever the page's author put there, and the same holds for a tool that reads an inbox, a ticket queue or a build log. The developer controls the tool but not those words. An attacker with influence over them might embed instructions meant to change what Claude does next. The name for this is indirect prompt injection, and on the Claude Messages API it can occur with any tool, async or ordinary.